Ten Claude API requests that share one long `system` document do not all cost the same once that document is cached. Request one pays full price. Requests two through ten pay less, though only for the cached text; content that is new in each request is not discounted. How much less depends on the model, with roughly 90% as an order of magnitude and no single figure valid everywhere. This billing pattern belongs to prompt caching, and the model-dependent number behind it is the cache read price.